# How to Update a Managed Agents Agent on Claude Platform on AWS with curl

These steps build an Update Agent request (`POST /v1/agents/{agent_id}`, part of the Managed Agents beta) for Claude Platform on AWS.

1. **Set the shell variables.** The command reads `AWS_REGION`, `AWS_ACCESS_KEY_ID`, `AWS_SECRET_ACCESS_KEY`, `AWS_SESSION_TOKEN`, `ANTHROPIC_AWS_WORKSPACE_ID` and `AGENT_ID`.
2. **Put the region in the host name.** The target is `https://aws-external-anthropic.$AWS_REGION.api.aws/v1/agents/$AGENT_ID`.
3. **Sign the request.** AWS Signature Version 4 (SigV4) is the signing scheme. Give curl `--aws-sigv4 "aws:amz:$AWS_REGION:aws-external-anthropic"`, whose last part is the signing service name, and pass the key pair with `--user`, access key ID first and secret access key after the colon.
4. **Send the session token.** It travels in its own header, `x-amz-security-token`.
5. **Identify the workspace.** Use the `anthropic-workspace-id` header; the URL path has no workspace segment on this platform.
6. **Write the body.** Include the fields to change, and optionally the agent's current `version`, taken from a create or retrieve response.

The assembled command:

```bash
curl https://aws-external-anthropic.$AWS_REGION.api.aws/v1/agents/$AGENT_ID \
    -H 'Content-Type: application/json' \
    -H 'anthropic-version: 2026-10-21' \
    -H 'anthropic-beta: managed-agents-2026-04-01' \
    --aws-sigv4 "aws:amz:$AWS_REGION:aws-external-anthropic" \
    --user "$AWS_ACCESS_KEY_ID:$AWS_SECRET_ACCESS_KEY" \
    -H "x-amz-security-token: $AWS_SESSION_TOKEN" \
    -H "anthropic-workspace-id: $ANTHROPIC_AWS_WORKSPACE_ID" \
    -d '{"description": "updated", "version": 1}'
```

`$AWS_REGION` shows up twice, once in the host and once in the `--aws-sigv4` string, and `aws-external-anthropic` also appears in both places. This body changes the description and leaves omitted fields such as `system` as they were. Because it supplies `"version": 1`, the update fails if the server holds a different version of the agent.